`AnthropicInferenceAccess` handles synchronous and batch inference on Claude Platform on AWS, and it is the narrowest AWS managed IAM policy sufficient for running inference. Claude Managed Agents writes are outside its scope: create, update, archive, delete, process and rotate actions are all absent. For a principal that runs inference and also uses every Claude Managed Agents action, attach `AnthropicLimitedAccess`.